**`scroll` action, browser toolset, Claude beta Messages API. Which input fields are required?**

Two are required: `scroll_direction` and `target`. The input type, `BetaBrowserScrollInput`, also has two optional fields, `scroll_amount` and `tab_id`. For `scroll_direction`, the allowed values are `"up"`, `"down"`, `"left"` and `"right"`, so the action scrolls both vertically and horizontally. The `target` must be a coordinate target, meaning a point in the viewport given as `x` and `y` pixels. An input that scrolls right and also sets the optional amount looks like this:

```json
{
  "scroll_direction": "right",
  "target": { "type": "coordinate", "x": 200, "y": 150 },
  "scroll_amount": 2
}
```